**Q: I'm new to user research. Should I run interviews or send out a survey first?**

A: The `synthesize-research` skill, part of the product-management plugin in Anthropic's knowledge-work-plugins GitHub repository, puts qualitative work first in what it calls the qual-quant feedback loop. The loop has three steps. Interviews and observation come first, because they reveal what is happening and why, and they generate hypotheses. Quantitative validation follows: surveys and analytics reveal how much and how many, and they test those hypotheses at scale. The third step is a qualitative deep-dive, where the researcher returns to qualitative methods to understand any quantitative findings that were unexpected. By that ordering, you would start with interviews and survey afterward.